Why `baseURL` and `APIKey`, but `apiKey` and `userId`? In the Anthropic SDK for TypeScript, initialisms are capitalized in PascalCase and camelCase except at the start of a camelCase name, while options and properties spell the word `Id`. Product names that are not initialisms, such as `GitLab`, retain their own capitals. A wrongly cased word in a new hand-written public name, parameter or option is an Important finding under the repository's REVIEW.md, unless the name overrides or implements an existing one or is the same option on another client.